**Is there any way to get Claude to look up medical research papers for me? I'm new to this and don't know what it's called.**

Yes, the PubMed connector does this. It is listed in the Claude marketplace at claude.com/marketplace/plugins/pubmed-connector, and its listing sums it up as "Search biomedical literature from PubMed". The connector gives Claude access to two collections. One is PubMed's biomedical citations, and the other is the full-text archive of PubMed Central. The marketplace listing has an "Add to Claude" link for adding the connector.